**Question:** Our first customers just finished linking to our app through Claude Platform OAuth. What can I do with them from here, and is it all click-ops in a dashboard?

**Answer:** You get two places to work: the Claude Console and your app's own back end. Managing linked customers covers seeing their usage, unlinking them or linking them again, and moving them to another organization or off their API key.

Plan around one caveat. Claude Platform OAuth, linked billing included, is a Beta Service: prerelease software provided under your agreement with Anthropic, such as the Commercial Terms of Service, and the Service Specific Terms. Endpoints, parameters and behavior can change during the beta, and it might not be suitable for production use.